**Q: `<TENANT_ID>` placeholder in the Claude federation setup. Where's the value, and what uses it?**

Open the Azure portal and go to **Microsoft Entra ID → Overview → Tenant ID**. You need this value before setting up Workload Identity Federation between Azure and the Claude API.

A v2.0 Entra token contains it in two claims:

```json
{
  "iss": "https://login.microsoftonline.com/<TENANT_ID>/v2.0",
  "tid": "<TENANT_ID>"
}
```

The `iss` claim is the issuer URL, and it already pins your tenant. Matching `tid` in your Anthropic federation rule (the rule that checks a token's claims) is therefore something you add only when you want defense in depth.